**`attributed_list_price` in Get Skill Usage**

`attributed_list_price` is the list-price (rate-card) value of the member requests attributed to a skill. The Claude API includes it on rows from Get Skill Usage (`GET /v1/organizations/analytics/skills`), available on a Claude Enterprise plan with a `read:analytics` API key. It reflects usage value regardless of how the usage was funded, so usage covered by seats counts here, unlike in `estimated_overage_spend`. The value is undiscounted, and it does not tie to billed spend or to the organization's spend reporting.